**Local session transcripts in the Compliance API**

Local session transcripts record sessions that run on users' machines, in apps such as Cowork and Claude Code. Anthropic's Compliance API stores them for 6 years by default. A finite custom conversation retention period, set on claude.ai's **Data and privacy** page under **Organization settings**, replaces that default. Separate rules apply in two cases: local sessions with zero data retention (ZDR) in effect aren't captured, and organizations with HIPAA readiness enabled get 30-day storage.